A job that runs every day but looks back 7 days will see the same Zoom meetings more than once, so it checks each one with `isArchived(meeting.uuid)` and skips those already archived. Only the remaining meetings go to `archiveRecording(meeting)`. The daily run is registered with this line:

```javascript
cron.schedule('0 0 * * *', downloadPendingRecordings);
```

That pattern of a 7-day window, a UUID check and a daily schedule is the batch example, `downloadPendingRecordings`, in the Zoom plugin's Recording & Transcription guide in anthropics/knowledge-work-plugins.